**Four specialist prompts built from the same parts**

A role sentence comes first, such as "You are a billing support specialist." or "You are a technical support engineer." Five numbered guidelines follow it. After them sits one line on tone or style, for example "Maintain a serious, security-focused tone.", and the text closes with the label "Input: ". That four-part layout is used by every route prompt (billing, technical, account and product) in the Python routing example of the Claude Cookbook's "Basic workflows" recipe, published December 19, 2024. Routing there means choosing a team's prompt from a ticket's content, and the example is a concept demonstration, not production code.